A technical writer who has just joined an open-source effort wants to add a long walkthrough for newcomers to Anthropic's Rust client library, and she goes looking for the folder where such tutorials are kept. She won't find one. The CLAUDE.md of anthropics/anthropic-sdk-rust, the file that sets out rules for contributors, says the repository has no guides. Instructions on how to use the Anthropic SDK for Rust belong on the SDK's page of the docs site, which the README gives as platform.claude.com/docs/en/api/sdks/rust.

What remains in the repository is short. Anything a caller must know about an item goes in that item's own docs, in a line or two. Any code block she adds to those docs must compile, and the wrapper code around the snippet is written as hidden lines.